With a client presentation due after lunch, Renée still has to explain how AI figured in her brand audit. She has been putting it off because she expects the wording to take an hour and assumes she needs a special tool.

She doesn't. An AI diligence statement, the short account of what AI did, what the author did, and how the result was verified, can be drafted with the help of any AI tool, Claude included. The process takes about 10 minutes. It works best when the author brings specifics about the project and about their own review process.

Before opening the chat, Renée jots down what she needs: the tasks she gave the AI, the materials she supplied, the claims she checked, and the sections she rewrote. She gives those details to the tool, asks for a draft, and then reads it against what actually happened.